Review comments that Qodo leaves on an open pull request can be fixed interactively or handled in batch mode, with commits made automatically and summary comments added to the pull request. The skill that pulls in those comments and supports both ways of fixing them is `qodo-pr-resolver`, one of two core skills in the Qodo Skills plugin for Claude Code.